**Worked example: one campaign, three DV360 skills**

Suppose a media planner is preparing a campaign in Google Display & Video 360 (DV360) and has added Display & Video 360 Skills - Automations.app to Claude. According to its Claude marketplace listing, the plugin contains 12 AI agent skills that span programmatic campaign planning, PMP deals, pacing, creative, Floodlight, reporting and experiments. The planner in this example needs three of them.

**Structure.** The planner first wants to lay out the campaign, its insertion orders and its line items. That is the job of `dv360-campaign-planning`, which plans all three by objective, inventory, audience and conversion measurement.

**Creative.** Next the planner wants the creative examined. The skill `dv360-creative-qa` reviews five things: the formatting, the preview, the landing destinations, creative approval and compatibility with inventory. Inventory was one of the four planning criteria, and it returns here as a question of whether the creative is compatible with it.

**Spend.** Later the planner wants to know how the budget is pacing. For this there is `dv360-budget-pacing`, which uses a flight-aware spend forecast to diagnose pacing. Its diagnosis applies to insertion orders and line items, the same two units that the planning skill handled beneath the campaign.

The order of the steps belongs to this example. The verbs come from the listing, where the first skill plans, the second reviews and the third diagnoses.